`max_budget_usd` is an option of the Claude Agent SDK, spelled `maxBudgetUsd` in TypeScript, and it is one of the deterministic caps on subagents (agents that the main model launches). The other caps, for harnesses built on Claude Code or the Claude Agent SDK, are two environment variables:

```text
CLAUDE_CODE_MAX_SUBAGENT_SPAWN_DEPTH
CLAUDE_CODE_MAX_CONCURRENT_SUBAGENTS
```

Older versions of Claude Code do not have these caps. Update Claude Code, along with any pinned SDK, before pointing the harness at Claude Opus 5.